**When a turn ends despite a block after structured output**

If you have Claude return structured output in Claude Code and the result matches your JSON schema, don't count on a hook to extend the turn. Neither a block (`"decision": "block"` or exit code 2) nor feedback sent in `additionalContext` is guaranteed to keep Claude going at that point, and the turn may finish regardless. The handler does still execute, because matching structured output triggers the `Stop` hook.